A new hire at a health insurer can't connect her github.com account to Claude, yet the teammate beside her clones repositories in Claude Code cloud sessions every day. She suspects her permissions are wrong.

The cause is the unified HIPAA configuration, a Claude Enterprise setting for organizations that handle protected health information under a Business Associate Agreement with Anthropic. Applying it turns off the built-in GitHub integration at **Organization settings > Connectors**, so developers can't connect a github.com account. Her teammate connected his account before the configuration was applied, and cloud sessions and cloud scheduled tasks can still clone and fetch with such an account. They can also push to non-public repositories in the organization's linked GitHub accounts, provided the Claude GitHub App has access to those repositories.